Starting Claude Desktop as administrator on Windows gives it administrator rights. So does running it under the built-in Administrator account, and so does running it as an administrator on a device where User Account Control is turned off. In any of these situations, an SSH remote session can't use an OpenSSH client whose `sshClientPath` starts with `%LOCALAPPDATA%\`. That kind of client, called a per-user OpenSSH client and supported from Claude Desktop 4.4212.0, requires the app to have no administrator rights.